`claude-haiku-5-5` with `output_config={"effort": "low"}` is the model and setting that the Claude Cookbook notebook "Low latency voice assistant with ElevenLabs" uses to get fast, high-quality replies. The request goes through `messages.create` in the Anthropic Python SDK with `max_tokens=1000`. The single user message holds `transcription.text`, the words that ElevenLabs speech-to-text recognized in the user's audio.

```python
message = anthropic_client.messages.create(
    model="claude-haiku-5-5",
    max_tokens=1000,
    output_config={"effort": "low"},
    messages=[{"role": "user", "content": transcription.text}],
)
```